A loop over many lookups, a branch that depends on what an earlier tool returned, and a bulky result set that needs aggregating before Claude reads it all point to the same Claude API feature. In each case, code written by Claude can do the looping, deciding or filtering inside a code execution container, with no sampling of Claude between tool calls. That feature is programmatic tool calling, used with the code execution tool at `code_execution_20260120` or later.